**Walkthrough: What Claude Does With a Customer Query at Gradient Labs**

Gradient Labs uses Claude across four key capabilities in its customer support platform for financial institutions. Consider a customer who sends a complex query to a bank that uses the platform. The four capabilities, as Anthropic's case study describes them without naming a Claude model version, apply as follows.

1. **Intent classification and reasoning.** Claude analyzes the query and determines the appropriate response path using Gradient Labs' knowledge graph.
2. **Knowledge graph integration.** Claude understands the query within the context of the company's comprehensive knowledge base, so that the answer is accurate and contextual.
3. **Standard operating procedure (SOP) execution.** An SOP is a complex multi-step process required in financial services. Claude follows it, determining next steps and using relevant tools.
4. **Response generation.** Claude writes a natural, human-like reply that keeps the quality and tone required for regulated financial institutions.

Two of these jobs are the platform's most critical functions, and Claude handles both: understanding customer queries in context and executing SOPs by working out the appropriate next steps.

Guardrails were part of the platform from the start. Gradient Labs could build them early because it focused on financial services instead of making a generic product, and it understood the sector's regulatory requirements deeply. Those requirements include detecting vulnerable customers and preventing unauthorized financial advice.

The case study reported that, with Claude, Gradient Labs has an AI Agent platform that is safe and compliant to work in regulated banks. It also credited Claude with giving the company the flexibility to automate almost 80% of tasks in customer support and operations functions.